**Q: Adding an MCP extension to my client. Where do I start?**

Start by reviewing the specification of the extension that you want to support. That is the first step for any Model Context Protocol (MCP) client, ahead of declaring support or implementing anything. Two example places to look are the `ext-auth` repository (github.com/modelcontextprotocol/ext-auth) and the `ext-apps` repository (github.com/modelcontextprotocol/ext-apps). After that review, three steps remain: declare support while reading the server's `extensions` from its `server/discover` response, implement the extension's protocol requirements, and submit a pull request to update the MCP Extension Support Matrix, which lists the clients that implement each official extension.